**A conversation about a locked Claude Compliance API toggle**

Two administrators are looking at the Compliance page in the Claude Console (`platform.claude.com/data-controls/compliance`). Their Console organization is linked to a Claude Enterprise parent organization, which centralizes identity, SSO, and SCIM for the organizations beneath it.

**Newer admin:** The **Compliance API** toggle is on and I can't move it. Is my role wrong?

**Senior admin:** Your role is fine. Our organization accepted the terms for Enterprise Frontier Safeguards, or EFS. A Claude Console organization with EFS can't disable the Compliance API on its own.

**Newer admin:** For what reason?

**Senior admin:** Two features rely on it: Safety Cases and Access Transparency. Since both need the Compliance API, there is no self-service off switch for us.

**Newer admin:** The parent sits above us. Suppose its owner turns the Compliance API off up there.

**Senior admin:** That change wouldn't carry down to us. Linked Claude Console organizations with EFS keep the Compliance API on when the parent turns it off. A credential restricted to our organization could still call a limited set of endpoints, including `GET /v1/compliance/activities`. Activities that belong to the parent, such as our members' sign-ins and group changes, would go unrecorded.

**Newer admin:** So where does a request to turn it off go?

**Senior admin:** To Anthropic. An organization that can't turn off the Compliance API asks its Anthropic account team, or contacts Anthropic support at https://support.claude.com.